One tool is listed for the MCP server that Bengo4.com developed to give Claude access to a Japanese legal database covering statutes, case law, books and guidelines. That server belongs to Legal Brain Agent (「LegalBrain エージェント」), a plugin on the Claude marketplace. On the plugin's page, the "Tools" heading has a single entry, and its name is `ask_legalbrain`.